A parking garage operator's billing agent stores login details for a payment partner through a C# utility. The utility runs inside a `limited` cloud sandbox on Claude Managed Agents (beta), and its vault credential request returns a 403 that begins `Requests sent from a sandbox with restricted network access are not allowed to set`. The developer wonders which part of the request was refused.

That opening identifies a vault credential request that failed because of what it set in its `auth` field. In the C# SDK the field is `Auth`, and the Go SDK uses the same capitalized name, so that is the property to look for in the utility.

The rejection comes from the Claude API, so adding entries to `AllowedHosts` does not fix it. The developer moves the vault credential call out of the sandbox and leaves `unrestricted` networking off.